# Reference: which cloud sessions and claude.ai chats get MCP tasks

MCP tasks are long jobs, such as exports or builds, that an MCP server runs itself. In the cloud they come from claude.ai connectors that support them. Some tools work only as tasks, so those tools fail in a place that has no tasks.

| Place | MCP tasks |
| - | - |
| Claude Code cloud sessions you start yourself, Anthropic-hosted environment | Calls can become tasks |
| Claude Code cloud scheduled tasks you create yourself, Anthropic-hosted environment | Calls can become tasks |
| New sessions started with the **Cowork** option in the message box that run in the cloud | Calls can become tasks |
| New chats in the unified Claude experience on Pro, Max, Ultra, Team, and Enterprise | Calls can become tasks |
| New chats in the unified Claude experience on Free | Only some accounts |
| Recurring work scheduled from a chat or from Cowork | Only some accounts |
| Claude Code cloud scheduled tasks in self-hosted environments | Expect calls without tasks |
| Chats and Cowork sessions in organizations with HIPAA or zero data retention enabled | Expect calls without tasks |

The last two rows are examples of cases without tasks and are not a complete list.

## What to do after a failure

- **An existing chat or Cowork session.** Tasks are not available in every existing chat. Retry the tool in a new chat or session, and switch to a terminal session if it fails again.
- **A place marked "only some accounts".** No account setting enables MCP tasks. Run the tool from a terminal session on a paid plan.
- **A place marked "without tasks".** Run any tool that needs tasks from a terminal session.